An engineer writing a terminal monitor for a code-migration service uses raw HTTP. She already watches whole sessions live, and to follow one subagent she copied that URL pattern and appended `/events/stream` after the thread ID. That is not the thread streaming path.

In Claude Managed Agents (beta), a session thread is one subagent's event stream in a multiagent session, and its SSE (server-sent events) path ends differently from the session's:

```
GET /v1/sessions/{session_id}/events/stream
GET /v1/sessions/{session_id}/threads/{thread_id}/stream
```

The first line, StreamEvents, is the session-level stream. The second, StreamThreadEvents, streams a single thread and has no `events` segment. The SDK name invites the mistake, because the Python and TypeScript method does contain that word: `client.beta.sessions.threads.events.stream`. Her HTTP client should use the `/threads/{thread_id}/stream` path and send `anthropic-beta: managed-agents-2026-04-01`.